**Skipping summary code in a threaded agent**

If you'd rather not write summarization logic, the API can produce the summary for a Claude message thread (a beta feature) when the conversation grows to a token threshold. This option exists on three platforms: Claude in Microsoft Foundry, Claude Platform on AWS, and the Claude API. Two limits apply. Compaction on demand isn't offered with threads, and a thread takes only one form of the edit that does the threshold work, which is `compact_20260112`.